Most of a construction project manager's day is spent on site, away from his laptop. He would like office work to continue during those hours, and he has no time to write out every step. Claude Duet, Anthropic's proactive agent for work, has its own computer and browser in the cloud, and for that reason it can keep working while the user is away. The manager communicates with it by messaging it in one ongoing conversation, as he would with a teammate. He can also hand it objectives instead of straightforward tasks, so what he sends can be the goal he wants reached. Anthropic described Claude Duet this way on December 10, 2026, when the app came out of research preview.